**One exact function call, or a dependable multistep agent**

Developers often want one of two things from Claude's tool calls. Some have a single function, such as a flight search, that breaks unless its arguments fit the schema exactly. Others are building an agent that works through several steps, say flights and then hotels, and need trustworthy parameters for every tool involved. Both needs point to the same Claude API feature: strict tool use, turned on per tool with `strict: true`. Responses that stop with `tool_use` carry inputs that conform to each schema.